**Troubleshooting: usage rows show `"not_available"` for `inference_geo`**

*Applies to:* `/v1/organizations/usage_report/messages` in the legacy Usage and Cost API, called by a Claude Console organization with Admin API credentials.

*Symptom.* You grouped a usage report with `group_by[]=inference_geo`, the data residency dimension used to verify geographic routing across an organization. Some usage carries the value `"not_available"` instead of `global` or `us`.

*Cause.* Models released before February 2026, meaning those prior to Claude Opus 4.6 and Claude Sonnet 4.6, don't support the `inference_geo` request parameter. Their usage is therefore reported as `"not_available"` on this dimension.

*Check.* Add a second grouping so each geo value is paired with a model. `group_by[]` can be repeated to split by more than one dimension:

```bash
curl "https://api.anthropic.com/v1/organizations/usage_report/messages?\
starting_at=2026-02-01T00:00:00Z&\
ending_at=2026-02-08T00:00:00Z&\
group_by[]=inference_geo&\
group_by[]=model&\
bucket_width=1d" \
  -H "anthropic-version: 2026-10-21" \
  -H "x-api-key: $ANTHROPIC_ADMIN_KEY"
```

*Isolate the older models.* `not_available` is itself a valid filter value. Replace `group_by[]=inference_geo` with `inference_geos[]=not_available` and keep `group_by[]=model` to target those models and see their daily usage.

*Isolate one geo.* Use `inference_geos[]=us` for US usage. Mind the spelling difference: the grouping value is singular, `inference_geo`, while the filter parameter is plural, `inference_geos[]`. The filter takes `global`, `us` or `not_available`.

Teams starting a new integration should use the Usage and Cost Analytics API, which is in beta.